**Remote Control and the `f` fix shortcut in Claude Code**

The `f` fix shortcut in `/usage`, which applies plan usage recommendations on Claude Code v2.1.305 or later, is unavailable while Remote Control is connected, and the footer shows no `f` hint during that time. If Remote Control connects while `/usage` is already open, pressing `f` closes the screen with this message:

```text
Nothing was sent. Turn off Remote Control to use fixes.
```

To get the shortcut back, disconnect Remote Control, run `/usage` again at the Claude Code prompt, and press `f`.